Findings are the individual risky acts that risk detection reports for a session in self-hosted Claude Managed Agents, one act per finding. Each carries transcript excerpts and a type of risk, for example **Followed a prompt injection**. Most, though not all, add a recommended fix and a link to the page where you make it. On the agent, the fix might be turning off tools it doesn't need or changing a tool's permission. In a vault, it might be moving a secret in or replacing it. In a memory store, it might be editing or removing a memory.